**The always-present fields of `SDKSessionInfo`**

`SDKSessionInfo` is the session metadata type in the TypeScript Agent SDK, returned by `listSessions()` and `getSessionInfo()`. Three of its fields are non-optional. `sessionId` is a string holding the session's unique identifier, a UUID. `summary` is a string holding the display title, which is the custom title, the most recent prompt, an auto-generated summary, or the first prompt. `lastModified` is a number giving the last modified time in milliseconds since epoch.

```typescript
import { listSessions } from "@anthropic-ai/claude-agent-sdk";

for (const s of await listSessions({ limit: 10 })) {
  console.log(s.sessionId, s.summary, s.lastModified);
}
```